Month-end reconciliation is the core job of a bookkeeping product's agent on `claude-opus-5-6`. Each mismatched ledger entry needs careful reasoning, yet the overall job should stay bounded. The developer has been lowering the reasoning setting to shrink the total spend and dislikes trading away care on individual entries.

Claude Platform has a separate control for each concern. The effort parameter governs how thoroughly Claude reasons about each step. A task budget caps the total work Claude can do across the agentic loop, counted in tokens and delivered to the model as an advisory countdown. The two are complementary, both live in `output_config`, and one request can carry both. Task budgets are in beta and need the `task-budgets-2026-03-13` header. In the Python SDK, thorough steps within a bounded total look like this:

```python
output_config={
    "effort": "high",
    "task_budget": {"type": "tokens", "total": 64000},
}
```